The self-hosted runner for Claude Code received a breaking change in version 2.1.349, released December 16, 2026. Sessions without workspace trust began to ignore any agent defined by a repository under the name of a built-in agent, such as `Explore`. The ignored agent's tool limits and turn limits were dropped along with it. The fix was to rename the repository's agent.